# Decision guide: is a zoom tool worth adding?

A zoom tool, as built in the Claude Cookbook, lets Claude ask for a region of an image and receive it cropped from the full-resolution original and magnified. Two questions decide whether to use it.

**Is the detail small relative to the image?** If so, the pattern fits. It is not limited to charts: it also suits scanned forms, schematics, photos of labels, UI screenshots, diagrams and dense documents.

**Is the gain worth the tokens?** Every zoom call sends the conversation again along with a magnified crop, so the added accuracy is paid for in extra tokens. The cookbook measured both sides on Chartography, a public benchmark from Surge AI with 100 chart-reading questions over dense, real-world charts.

| Model | Accuracy, no tool | Accuracy, zoom tool | Mean cost per question, no tool | Mean cost per question, zoom tool |
|---|---|---|---|---|
| `claude-fable-5` | 29% | 73% | 0.08 | 0.95 |
| `claude-sonnet-5` | 13% | 44% | 0.02 | 0.64 |

The gains were 44 points for `claude-fable-5` and 31 points for `claude-sonnet-5`. Accuracy came from a single pass on the public Claude API on 2026-07-18, with a model judge grading free-form answers. Cost was the mean of a 30-question usage sample taken on 2026-07-19 at public API prices, with `claude-sonnet-5` at its introductory price and the judge's cost left out.

For both models, accuracy more than doubled while the cost per question grew more than tenfold. A workload that depends on tiny labels or close lines should weigh those two changes against each other.